A standard scVI model can be made aware of the system (the technology behind each dataset) by registering it with `categorical_covariate_keys=[system_key]`. Batches within a system are registered through `batch_key` when `adata.obs` has such a column, with `None` as the fallback. The model is `scvi.model.SCVI` with `n_layers=2`, fitted by `model.train(max_epochs=300, early_stopping=True)`. No SysVI class is involved in this training step, even though it belongs to `integrate_cross_system` in the sysVI reference of the scvi-tools skill, part of the bio-research plugin in `anthropics/knowledge-work-plugins`.